**How the batch tool works, step by step**

The batch tool pattern for Claude tool calling, taught in the Claude Academy course "Claude with Google Cloud's Vertex AI", lets Claude request several tool runs through one tool. It has four steps:

1. The developer defines a batch tool schema telling Claude that it can run multiple other tools in parallel.
2. Claude calls the batch tool with a list of tool invocations instead of calling those tools directly.
3. The developer's code processes the list and executes each tool call.
4. The developer returns the combined results to Claude.